Whenever Jonas's deployment command for Claude Code fails on someone else's machine, he asks the same three questions. Were you inside a repository? Could you write to that folder? Was the settings file there? He would rather the command answered them itself.

The diagnostic command example in the marketplace-considerations reference, part of the command-development skill in the plugin-dev plugin (anthropics/claude-plugins-official), checks these common issues when an operation cannot complete:

```
Checking common issues:
- Git repository: $(git rev-parse --git-dir 2>&1)
- Write permissions: $(test -w . && echo "OK" || echo "DENIED")
- Required files: $(test -f config.yml && echo "Found" || echo "Missing")
```

The first line runs `git rev-parse --git-dir 2>&1` to check for a Git repository. The second prints "OK" or "DENIED" for write permissions on the current directory. The third prints "Found" or "Missing" for a required file, `config.yml` in the example. The output helps debugging, and the example asks users to include it when seeking support.